# Worked example: previewing a retailer's quarter

An analyst has installed the earnings-reviewer plugin from Anthropic's anthropics/financial-services repository and covers a retailer that reports soon. The analyst asks for an "earnings setup" on the company. That wording is one of the triggers for the `earnings-preview` skill, along with "earnings preview", "pre-earnings", "what to watch for [company] earnings" and "preview Q[X] for [company]".

**Context comes first.** The skill tells Claude to identify the retailer and the reporting quarter, then pull consensus for revenue, EPS (earnings per share) and key segment metrics by web search. It also calls for the earnings date and time, pre-market or after-hours, and a review of the previous quarter's call for guidance or commentary.

**Operational metrics follow the sector.** For Retail, the skill lists same-store sales, traffic and basket size. A Tech/SaaS company would instead get ARR (annual recurring revenue), net retention, RPO (remaining performance obligations) and customer count. An industrial company would get backlog, book-to-bill and price vs. volume.

**Three scenarios go into one table.** The skill's template is:

```
| Scenario | Revenue | EPS | Key Driver | Stock Reaction |
|---|---|---|---|---|
| Bull | | | | |
| Base | | | | |
| Bear | | | | |
```

For each row, the skill asks three questions. What would need to happen operationally? What management commentary would signal this outcome? How has the stock moved on similar prints in the past? For the retailer, the operational answer could be framed in terms of same-store sales, traffic and basket size.

The repository's README says that such drafts are analyst work product for review by a qualified professional, not investment advice.